**Q: I chase the same company about overdue invoices all the time. How would an action in Anthropic's email-agent demo build and send that message?**

That matches the send-to-a-specific-recipient pattern in the demo's action-creator skill (claude-agent-sdk-demos repository). An action is a one-click template, and its handler function composes the body from a template string filled with the action's parameters. It then sends the email with `context.sendEmail({ to, subject, body })` and returns the result. The skill's example is a payment reminder to ACME Corp:

```typescript
const body = `Hi ${recipientName},
Your invoice ${invoiceNumber} for ${amount} is ${daysPastDue} days past due...`;

await context.sendEmail({
  to: "accounts.payable@acmecorp.com",
  subject: `Payment Reminder: Invoice ${invoiceNumber}`,
  body
});
```

In this example the recipient's address is written into the handler, while values like the invoice number are interpolated.